"How people are using Claude Cowork," Anthropic's study of May 2026 sessions, was described by the company as just a single snapshot. Anthropic noted that Cowork was still new and its uses were evolving quickly. It intended the study as a reference point for people figuring out how to integrate AI products into daily work, and said it planned to continue publishing data as usage grows and shifts.